**Post-incident review: two wrong turns with Vault's `kubernetes` login**

*Summary.* Our team lost time connecting two self-hosted Claude Managed Agents servers to HashiCorp Vault, which stores their vault credential secrets. Both problems involved the `kubernetes` login method, in which the server logs in to Vault with its pod's service account token.

*First problem: the Helm chart install.* We set `kubernetes` on a server deployed with the server Helm chart. The chart gives the server's pods no service account token, so the method can't work there. It is meant only for a Kubernetes install of your own whose server pod has such a token.

*Fix.* We switched to `approle`, the method for the Helm chart, Docker Compose, and hosts. The AppRole secret ID went into a Secret in the server's namespace under the key `secret-id`, and we named that Secret in the chart's `server.extensionFiles.secretName`. Every key of that Secret appears as a file under `/run/cma-server/extension-files/`, which gave us the path:

```yaml
secret_store:
  type: hashicorp_vault
  address: https://vault.internal:8200
  prefix: cma-server/prod/
  approle:
    role_id: <role-id>
    secret_id_file: /run/cma-server/extension-files/secret-id
```

*Second problem: the hand-built install.* This server's pod did have a token, so `kubernetes` was a valid choice. We had bound the Vault Kubernetes role to `cma`, which is the sandboxes' namespace.

*Fix.* We rebound the role to the server's namespace and the server's service account.

*Option not needed.* `token_file` serves any Vault login method other than these two. It requires Vault Agent beside the server, writing its token to a file such as `/run/vault/token`.